No API key and no proprietary SDK are needed for Claude Desktop, Claude Code, Codex, Gemini CLI, Cursor, OpenCode, Pi or another MCP-compatible client to draw on a user's recorded meetings. The meetings are kept as structured plain-markdown files under `~/meetings/`, and local tools that are aware of the user's access policy make them available to those clients. This arrangement belongs to Minutes Conversation Memory, a plugin listed in the Claude marketplace on claude.com.